**More setup in exchange for better results**

Sending every request to Claude through one generic approach is the simpler thing to build. Creating several specialized pipelines, each for its own category of request, adds complexity up front. The extra work pays off in output that is significantly better than what the single approach delivers across varied request types. This exchange of initial complexity for quality is the central trade-off in adopting a routing workflow, the pattern that classifies input before choosing a pipeline.